**Delete Invite endpoint (Claude API, beta)**

Delete Invite is an endpoint of the Claude API that deletes a pending organization invite. Its method and path are `DELETE /v1/organizations/invites/{invite_id}`, where `{invite_id}` stands for the ID of the invite being removed. The Claude API reference lists it among the beta organization endpoints. The operation is defined for invites that are still pending.